**Show logs after a Claude Code startup timeout**

**Show logs** is the link under a conversation's error in the Claude Code VS Code extension, and after a startup timeout it reveals how far Claude Code got before the extension stopped it. Before extension v2.1.334, the link was labeled **View output logs**. The Command Palette offers another route through **Claude Code: Show Logs**. When reporting the problem at https://github.com/anthropics/claude-code/issues, include the log entries around the `Subprocess initialization` line.